**Q: My handler for Anthropic's beta session events only listens for `agent.tool_result`. It sounds like I need to catch a second type for built-in tools too. Do I?**

You do. The result of a built-in tool call can arrive as either a `user.tool_result` event or an `agent.tool_result` event, so a client should handle both. The rule applies to both endpoints that return a session's events in Anthropic's beta API:

```
GET /anthropic/v1/sessions/{session_id}/events          List Events
GET /anthropic/v1/sessions/{session_id}/events/stream   Stream Events
```

List Events lists the session's events, and Stream Events streams them. Whichever one you read from, a handler that matches only `agent.tool_result` can miss built-in tool results delivered as `user.tool_result`.